**Q: I've been writing Kotlin for years across several kinds of builds. Is the Kotlin LSP plugin for Claude Code tuned equally for every Kotlin project type?**

No, it has a specific target. The Kotlin LSP plugin for Claude Code is optimized for JVM-only Kotlin Gradle projects, meaning Kotlin projects that build with Gradle and target only the JVM (Java Virtual Machine). Both conditions are part of the statement in its marketplace listing: the build is Gradle, and the target is JVM-only. A project that meets both is the case the plugin was optimized for. The listing makes no claim about how well the plugin's completion, diagnostics or refactoring work in projects set up differently.